Already handled does not mean irrelevant when a client tails a Claude Managed Agents stream after reconnecting. The event that ends the turn might have been read from `events.list()` moments earlier, which puts its ID in the set of seen IDs. When the live copy arrives, a `continue` for known IDs jumps past the exit conditions and the loop keeps waiting forever. Deduplication should cover only the call to the application's handler. The breaks on `session.status_terminated`, and on `session.status_idle` with a stop reason type other than `requires_action`, belong outside the seen-ID condition.